**Missing email addresses after staff leave**

A staffing agency with high turnover groups employees' desktop Claude conversations by email address. Every month some rows land in a blank bucket, and the join to the workspace table fails on others.

Both gaps are defined behavior of local sessions, the Compliance API's records of conversations run on users' machines, available to Claude Enterprise organizations. Group on `user.id`, which is always set and survives account deletion. `user.email_address` becomes `null` once the account is deleted, or once the person no longer belongs to an organization the Compliance Access Key can read. `workspace_id` is `null` when the session had no associated workspace, so that join must be optional.

```json
"workspace_id": null,
"user": {
  "id": "user_01HqRsTuVwXyZaBcDeFgHiJk",
  "email_address": null
}
```